A design-collaboration company groups Claude Platform Access Transparency events by workspace in an internal report. The developer marks the entire event, including `workspace_uuid`, as cryptographically verified once its proof passes.

That label claims too much. In the Access Transparency transparency log (beta), proofs apply to leaves, the deterministic serializations of events that are appended to the log. A leaf version determines which fields a leaf includes. Any served field that no leaf version includes falls outside the proof, and `workspace_uuid` is one such field. Future additions follow the same rule: a field added to events later gains coverage only after a leaf version includes it. The developer can still group by `workspace_uuid`, but the report should mark only leaf fields as verified and show the workspace value as served without proof.